**Q: I'd rather not chase every developer to edit a settings file for team spend logging. Can I assign the group centrally from the Claude apps gateway?**

You can. `attributionProject` is the Claude Code setting that names the group a developer's spend is logged under, and the gateway can serve that key in a gateway policy. Look at what developers already receive first: a policy that you create for this can replace a developer's current policy or their endpoint-managed settings. The value must match the group as your identity provider sends it, letter case included. The other requirements still hold: `billing_group_tag` set in the `admin:` block of `gateway.yaml`, and Claude Code v2.1.327 or later on each gateway replica and on developers' machines.